Fable 5.1 and Mythos 5.1 are the previous versions of the Claude Fable and Claude Mythos lines, and the Claude API still serves both. "Fable 5.1" maps to `claude-fable-5-1` and "mythos 5.1" maps to `claude-mythos-5-1`. For new work the preferred IDs are the 5.2 releases, `claude-fable-5-2` and `claude-mythos-5-2`, with the Mythos 5.2 ID available to verified organizations only.